The microphone button on the Claude Android widget starts a new chat and begins voice dictation when tapped. A user who hasn't already granted voice permissions may need to grant them. The widget is a home screen feature available on Android 8.0 Oreo and above, and interactions started from its microphone button count toward the user's usage limit.